Spending $10,000 on Amazon ads to win a customer who will spend $1,000 in total is off limits, Accenture's Katherine Mohrig explained, yet "the agent can choose to place an ad if it believes that will further its goals, and it will generate content for that ad." Her example illustrates the guardrails on brand, action, profitability, and spend that were added to the go-to-market agent Cox Communications and Accenture were piloting, as covered in Anthropic's June 29, 2026 case study.